**Q: We connected a second MCP server, and I'm worried my Agent Skill will get confused about which tool I mean. How should `SKILL.md` refer to tools?**

Write every MCP (Model Context Protocol) tool reference as a fully qualified name, meaning the server name, a colon, and then the tool name:

```
ServerName:tool_name
```

Always use this form in the Skill's instructions, because it avoids "tool not found" errors. When the server prefix is missing, Claude might fail to locate the tool. That risk is greatest in your new situation, where more than one MCP server is available. Go through `SKILL.md` and change any bare mention such as `create_issue` to its prefixed version, `GitHub:create_issue`.